The file `rendering/claude-artifact.md`, in the `k12-lesson-plan-creation` skill of Anthropic's anthropics/k12-teacher-skills repository, includes a short rule on design systems for a lesson's Design canvas of printable pages. Claude is to use a design system in two cases: one is marked as the default, or the teacher names one. For every other case the instruction reads, "Otherwise don't ask about one."